An omitted `thinking` parameter yields adaptive thinking when a Claude API request goes to Opus 5+ or Sonnet 5+, the same mode that `thinking: {type: "adaptive"}` requests explicitly. Three of those models are stricter: Claude Opus 5.6, Claude Sonnet 5.6 and Claude Opus 5.5 take no setting other than adaptive, and they return a 400 for `disabled` and for `budget_tokens`. This TypeScript SDK request runs with adaptive thinking:

```typescript
const stream = client.messages.stream({
  model: "claude-opus-5-6",
  max_tokens: 64000,
  messages: [{ role: "user", content: "Write a story" }],
});
```